To tell her helpers apart, the developer of a tabletop-game design tool asks each subagent to prefix its output with a label such as "[BALANCE]" or "[LORE]", then sorts the text with regular expressions. Claude Managed Agents (beta) already keeps this separation. A multiagent session has session threads, which are event streams kept per subagent. Each has a `thread_id` nested under its session:

```
GET /v1/sessions/{session_id}/threads               ListThreads
GET /v1/sessions/{session_id}/threads/{thread_id}   GetThread
```

She calls ListThreads to discover the threads, then addresses the one she wants with both IDs. The list is paginated, so her code should keep fetching pages instead of assuming that the first response is complete. Requests need an API key, `anthropic-version` and `anthropic-beta: managed-agents-2026-04-01`; in Python and TypeScript, `client.beta.sessions.threads.list` sets the beta header.